**My hook decides that a click shouldn't go through. I figured I'd return `None` from `execute` and call it blocked. Correct?**

The way to refuse is `ToolError`. In the browser toolset of Anthropic's SDKs, which is in beta for Python and TypeScript, an overridden `execute` wraps each call that Claude makes to a driver member, such as `navigate` or `get_page_text`. To turn the call down from there, raise `ToolError` in Python or throw `ToolError` in TypeScript. Put that check ahead of the call to the parent's `execute` if the action must not run at all. One more thing comes with any `execute` override: the SDK counts every member as implemented, so disable the ones your driver lacks in `configs`.